# Worked Example: Drawing a Systematic Sample from 1,000 Transactions

This example follows the audit-support skill in Anthropic's finance plugin, which supports SOX 404 testing of internal controls over financial reporting. Suppose that a control operates on every transaction, that 1,000 sequential transactions passed through it during the period, and that the tester wants even coverage of that period.

**Step 1: Find the sample size.** The skill's guidance treats a per-transaction population of 250 or more as large and recommends 25 items at low risk, 40 at moderate risk and 60 at high risk. A per-transaction population under 250 would call for 20, 30 or 40 items, the same figures that apply to daily controls (population about 250). Assume low risk here, so the sample is 25.

**Step 2: Check for reasons to test more.** Five factors increase the sample size: higher inherent risk in the account or process, a control that is the only one addressing a significant risk, a deficiency identified in a prior period, a new control that earlier periods did not test, and reliance by the external auditor on management's testing. Assume that none applies.

**Step 3: Confirm the method.** Systematic selection fits a sequential population when even coverage is the goal. It is simple to execute, but periodic patterns in the population could bias the results.

**Step 4: Calculate the interval.** Population size divided by sample size is 1,000 / 25, or 40.

**Step 5: Select the items.** Choose a random starting point within the first interval and take every Nth item from there. In the skill's illustration the start is item 17, which gives 17, 57, 97, 137 and so on.

The skill offers no audit or legal advice, and the resulting workpaper should go to a qualified financial professional for review.